**Q: Can I narrow the connector request list to what one person asked for that's still undecided?**

Yes. List Connector Requests, in the beta Connectors API for Claude Enterprise organizations, has three optional array filters, and they combine:

- `actor_ids[]` returns only Connector Requests these members asked for. It takes user IDs prefixed `user_`, at most 100.
- `directory_connector_ids[]` takes directory connector IDs prefixed `mcpd_`, at most 100.
- `status[]` takes `approved`, `denied` or `pending`. Omit it to get all statuses.

For your case, combine a member's ID (held in `$USER_ID` here) with `pending`:

```bash
curl -G https://api.anthropic.com/v1/organizations/connector_requests \
    -d "actor_ids[]=$USER_ID" \
    -d 'status[]=pending' \
    -H 'anthropic-version: 2026-10-21' \
    -H 'anthropic-beta: ce-connectors-2026-09-16' \
    -H "Authorization: Bearer $ANTHROPIC_API_KEY"
```